**Troubleshooting: "I approved the change in chat, but nothing happened"**

*Applies to:* the merchant agent in Claude for commerce, the open-source blueprint for commerce agents on Claude.

*Symptom:* The agent proposed a price change, the operator typed "approved," and the price did not change.

*Cause:* This is the intended behavior. Typing an approval in chat approves nothing. Each write the merchant agent proposes, whether a listing update, price change, inventory action, promotion, or campaign, becomes a staged change with a server-generated ID, and the operator sees it as a preview card. It takes effect only when a person approves it outside the conversation.

*Fix:* The blueprint implements the agent on three runtimes, and each has its own approval mechanism.

| Runtime | Where a person approves |
| --- | --- |
| Messages API | A button in the merchant portal |
| Claude Agent SDK | A confirmation prompt in the console |
| Claude Managed Agents | An always-ask permission policy on the apply tool |

*If the approval was given correctly:* Look at the guardrails, which are the store's limits on a change. They include maximum price move, promotion depth, restock size, campaign budget, and protected fields. The check runs when a change is staged and runs again at apply time, so passing the first check does not skip the second.

*To see staged changes in action:* The blueprint ships runnable retail, travel, telecom, and entertainment examples, along with a Claude Code plugin that scaffolds the design against your systems. The entertainment portal, for instance, includes event pacing, hold releases that add real capacity, and fee-preserving price moves.